Imagine a request that has passed outer mTLS, the check against unauthorized clients, and arrived encrypted under inner TLS, the defense against payload inspection. Neither of those layers is the one aimed at unauthorized use of a server's tools. For MCP tunnels on Claude Platform, a research preview that reaches private Model Context Protocol (MCP) servers, that protection comes from a third layer working independently of the two TLS layers: OAuth, configured on every MCP server.